After the latest sync, five of a newsroom's six plugins reached staff in claude.ai. Olga, the IT administrator, sees an error for the missing one that begins `Plugin contains a top-level bin/ directory`, and she considers uploading it by hand as a workaround.

That upload would fail too. By default, claude.ai rejects any plugin distributed through organization settings that has a top-level `bin/` directory. The rule covers both routes: marketplace sync from a Git repository, and direct upload to **Plugins & skills** or **Plugins** in **Organization settings**.

The other five arrived because, on marketplace sync, organization sync rejects only the offending plugin and syncs the rest of the marketplace. Olga asks the plugin's maintainer to move its executables out of `bin/` into another directory, such as `scripts/`.